Access Transparency, Claude Platform's audit record of human access to customer content by Anthropic personnel, can be on for a whole organization or for only some of its workspaces. When Anthropic enables it at the organization level, it covers all workspaces. When it is on for only some workspaces, the remaining workspaces get no records.